**Q: Added the Filesystem Server to my config. Nothing appears in Claude Desktop. What now?**

When a local Model Context Protocol (MCP) server such as the Filesystem Server is missing from Claude Desktop, work through five checks:

1. Restart Claude Desktop completely. The app loads a new configuration only on restart.
2. Check the syntax of `claude_desktop_config.json`.
3. Confirm that the file paths in that file are valid and absolute, not relative.
4. Read the MCP logs to see why the server isn't connecting. They are in `~/Library/Logs/Claude` on macOS, `%APPDATA%\Claude\logs` on Windows and `~/.config/Claude/logs` on Linux.
5. Run the server manually from the command line and watch for errors. On macOS or Linux, with your own username:

```bash
npx -y @modelcontextprotocol/server-filesystem@2.4.1 /Users/username/Desktop /Users/username/Downloads
```